While reading a pull request for the Anthropic Terraform provider, a reviewer spots three separate changes that would each leave current users worse off. The author clearly meant all of them and raised the version number. She considers folding them into one gentle remark.

REVIEW.md in the anthropics/terraform-provider-anthropic repository rules that out. Each breaking change is reported as a blocking finding at the highest severity the reviewer has: Important, fix before merge. It is never a nit, and there is one finding per break, so she writes three. Neither the version number nor how intentional the change looks alters this.

The only exceptions are two allowed cases that REVIEW.md defines: an error moved from apply to plan, and a break that comes with a state migration. Each has conditions that the pull request must show hold; otherwise the change is a break like any other.